**Setting `anthropic-user-profile-id` once for all reads**

*To keep my Safety Cases client simple, I planned to attach one user profile ID as a default header on every message read. Any problem with that?*

Yes, it would cause 404 errors. On Claude Platform, with a key that can read user-profile messages through the beta Safety Cases API (some Enterprise Admin API keys, in some organizations), the header has to be decided per message:

| Message | `anthropic-user-profile-id` | What returns 404 |
| --- | --- | --- |
| Has a user profile | That profile's ID | A missing ID, or another profile's ID |
| Any other message | Leave it out | Sending an ID |

A fixed default would fail on every message without a profile and on every message that belongs to a different profile.